**`--ablation none` and the no-plugin baseline**

`--ablation none` is the option that makes Claude Code's `claude plugin eval` skip its baseline runs. By default the command runs each case both with the plugin and without it. The runs without it form the no-plugin baseline, and the `Δ` figure compares the plugin's runs against that baseline. In the JSON result, baseline runs appear under `cases[].arms.without`. Cases that resume a transcript through `context.history_file` are an exception to the default and run one arm.

```bash
claude plugin eval . --ablation none
```